A Claude API request may send the `fine-grained-tool-streaming-2025-05-14` beta header while one of its tools still needs each parameter value buffered and validated by the API before delivery. Leaving that tool's definition silent does not achieve this, because the header switches unset tools to fine-grained streaming. The tool stays buffered when its definition explicitly sets `eager_input_streaming` to `false`, which takes effect regardless of the header.